An application that sends text together with images and expects a text answer fits the input and output types of Claude Opus 5.5. Two size limits shape such requests. A response on the synchronous Messages API can run to at most 128K tokens, and the context window holds 1M tokens. These figures are the max output and context window specifications of Claude Opus 5.5.